**Q: My understanding is that the Zoom plugin's Windows meeting listener covers eight meeting states and reports anything else as unknown. Is that correct?**

Yes. The `MeetingServiceEventListener` template in the partner-built Zoom plugin's Windows Meeting SDK reference (in Anthropic's knowledge-work-plugins repository) handles eight Zoom Meeting SDK `MeetingStatus` values inside `onMeetingStatusChanged`. They are `MEETING_STATUS_IDLE`, `MEETING_STATUS_CONNECTING`, `MEETING_STATUS_WAITINGFORHOST`, `MEETING_STATUS_INMEETING`, `MEETING_STATUS_DISCONNECTING`, `MEETING_STATUS_RECONNECTING`, `MEETING_STATUS_FAILED` and `MEETING_STATUS_ENDED`. Each of these prints its own status line to the console. A status outside that set reaches the default branch, which logs it as unknown and prints the value in parentheses:

```cpp
default:
    std::cout << "Meeting status: UNKNOWN (" << status << ")" << std::endl;
```